Wiring diagrams for vintage synthesizers fill the archive of a repair-shop assistant. The developer previously shipped a feature that sent photos of circuit boards to Claude and wrote a test plan around what image input can and can't do. Now the service manuals arrive as PDF files, and the developer expects that a document format makes those cautions irrelevant.

That expectation is wrong for PDF support in the Claude API. The feature relies on Claude's vision capabilities, and each page is processed as an image. It is therefore subject to the same limitations and considerations as other vision tasks.

In practice, the developer should review the limitations and considerations that apply to Claude's vision, and carry the photo feature's test plan over to the manuals. A diagram sent inside a `document` content block deserves the same checks as one sent as a picture.